**Q: What data comes with each of Claude's replies in the Python Agent SDK? I'd like to log the model and token counts.**

Replies arrive as `AssistantMessage`, a dataclass that has both:

```python
@dataclass
class AssistantMessage:
    content: list[ContentBlock]
    model: str
    parent_tool_use_id: str | None = None
    error: AssistantMessageError | None = None
    usage: dict[str, Any] | None = None
    message_id: str | None = None
    stop_reason: str | None = None
    session_id: str | None = None
    uuid: str | None = None
```

`content` (the response's content blocks) and `model` (the model that generated it) are required. The remaining seven fields default to `None`. `usage` holds per-step token usage with the same keys as `ResultMessage.usage`, where `ResultMessage` is the final message carrying cost and usage. Since `usage` is optional, check for `None` before reading it. `error` is set when the response encountered an error.